Deep into a debugging session with Claude Code, a firmware developer sees a sandboxed build fail because it can't write to `/tmp/build`. She knows which setting to change, but she expects to have to quit, edit the file, and start Claude Code again.

A restart isn't needed. When a `sandbox.filesystem` list is edited during a session, Claude Code applies the change to the running session. These lists control which paths sandboxed commands can read and write: `allowWrite`, `denyWrite`, `denyRead`, `allowRead`, and `ask`. She opens her `settings.json`, adds the build directory to `allowWrite`, saves the file, and asks Claude to run the build again in the same session:

```json
{
  "sandbox": {
    "filesystem": {
      "allowWrite": ["/tmp/build"]
    }
  }
}
```

Narrowing access, such as adding a `denyRead` entry, is applied to the running session the same way.